# How to set up the productivity plugin

The productivity plugin is one of Anthropic's own plugins, published in the knowledge-work-plugins repository on GitHub. It is primarily designed for Cowork, Anthropic's agentic desktop application, though it also works in Claude Code. It provides three things: task management, workplace memory and a visual dashboard.

**Step 1: Install it.** Add the marketplace first, then install the plugin from it.

```
claude plugin marketplace add anthropics/knowledge-work-plugins
claude plugin install productivity@knowledge-work-plugins
```

**Step 2: Connect your tools, if you have them.** The plugin's README recommends connecting communication and project management tools for the best experience. Without them, you manage tasks and memory manually. To check which tools are connected, or to look up an unfamiliar placeholder, open the plugin's `CONNECTORS.md` file, which also lists alternative tools in each category.

**Step 3: Run `/start`.** This command initializes tasks and memory and opens the dashboard. The README's example workflow shows the sequence:

```
You: /start

Claude: [Creates TASKS.md, CLAUDE.md, memory/ directory, and dashboard.html]
        [Opens the dashboard in your browser]
        [Asks about your role, team, and current priorities to seed memory]
```

**Step 4: Answer the questions.** In that example, the questions about role, team and current priorities are what seed the plugin's memory.

**Step 5: Look over the dashboard.** The dashboard is a local HTML file. It presents your tasks as a board and gives a live view of what Claude knows about your workplace. You can edit from the board or from the file, and the two stay in sync.